Someone who wants to analyze data and launch bioinformatics workflows while working in Claude can connect Latch to Claude. That connection is made through the Latch MCP. In the Claude marketplace, the Latch MCP appears among the plugins under the name LatchBio, and the listing uses data analysis and the launching of bioinformatics workflows as its summary of what it is for.